**One check per token, one check per connection**

A Claude Tag gateway is a service your organization operates in front of its internal systems, and two verifications are involved in using it. On each token Claude sends, the gateway itself must confirm that the token is your organization's; that recurring test is called the subject check. When you connect the gateway, the console tests a single time whether the gateway carries out that test; this one-time verification goes by the name connection check.